**Connecting a Python MCP client with machine credentials**

Listing tools from an MCP (Model Context Protocol) server as an unattended Python service involves three layers. Innermost, `Client(transport)` from `mcp` makes calls such as `list_tools()`. Its transport comes from `streamable_http_client`, which takes the server URL and an `http_client`. The credentials enter at the outermost layer: the provider, either a `ClientCredentialsOAuthProvider` for a secret or a `PrivateKeyJWTOAuthProvider` for a private key, becomes the `auth` argument of `httpx2.AsyncClient`.

```python
import httpx2

from mcp import Client
from mcp.client.streamable_http import streamable_http_client


async def list_tool_names(provider):
    async with httpx2.AsyncClient(auth=provider) as http_client:
        transport = streamable_http_client(
            "https://mcp.example.com/mcp",
            http_client=http_client,
        )
        async with Client(transport) as client:
            tools = await client.list_tools()
            return [t.name for t in tools.tools]
```